**Q: In the Claude Security plugin, are reachability, impact and defenses the angles that the researchers search from?**

Those three belong to the verification panel, not to the researchers. The Claude Security plugin for Claude Code uses the word "lens" for both groups of agents, with different meanings. A researcher hunts for bugs, and its lens is a vulnerability category: either a single category or every category that its group kept. A panel voter checks a candidate finding, and its lens is reachability, impact or defenses. The plugin's report spec, which governs `CLAUDE-SECURITY-RESULTS.md`, tells the report writer never to present the panel's three lenses as the researchers' lenses.